Sales, marketing, legal and operations teams are expected to automate workflows and build their own tools while needing little or no help from engineers and little or no coding expertise. Anthropic labels this forecast "Coding capabilities democratize beyond engineering." It appears in Trend 7 of the 2026 Agentic Coding Trends Report, which covers non-technical use cases expanding across organizations.